**Why would my Instagram carousel from Canva show green hills and clouds where my product photos were supposed to be?**

The likely cause is unfilled image slots. The gotchas file of canva-creator, a skill in Anthropic's small-business plugin, explains that multi-image social templates such as Instagram carousels and product grids can have 3 or more image slots. When the brief supplies 1 photo and the template demands 3, the empty slots silently render Canva's stock landscape graphic of generic clouds and green hills. The design looks complete until the owner opens it, for example with slide 1 populated and slides 2 and 3 showing identical landscapes. This pitfall applies only to social templates with multiple image slots, since email rows skip Canva entirely in this skill.